A head of people runs a small team that spends its days answering the same questions, and her staff are worn out while development programs go unplanned. Down the hall, developers grumble about waiting in the IT queue just to locate a document.

Anthropic describes easing both problems with Ask Claude, the internal knowledge assistant it built and connected to all company documentation sources. For Anthropic's lean people operations team, the company says Ask Claude reduces ticket volume substantially, prevents burnout, and frees HR professionals for higher-value work such as strategic planning and employee development. Anthropic adds that the system particularly benefits technical teams, who can debug issues and find technical documentation without waiting on IT support queues.